**Q: Newbie here. My shell has three AWS variables: an access key ID, a secret key and a session token. I can see where the first two go when I update my Claude agent on AWS, but what do I do with the third one?**

Send it as a header named `x-amz-security-token`. In an Update Agent request (the Claude Managed Agents beta call `POST /v1/agents/{agent_id}`) on Claude Platform on AWS, the three credentials are placed like this:

```bash
--user "$AWS_ACCESS_KEY_ID:$AWS_SECRET_ACCESS_KEY" \
-H "x-amz-security-token: $AWS_SESSION_TOKEN"
```

The access key ID and secret access key share the `--user` option, which curl uses together with `--aws-sigv4 "aws:amz:$AWS_REGION:aws-external-anthropic"` to sign the request. The session token travels separately in its own header. Keep the double quotes so that your shell expands `$AWS_SESSION_TOKEN`.